A DevOps engineer supporting a field-service scheduling assistant set up the company's Amazon S3 bucket for Anthropic with CloudFormation. Now she has to cut off Anthropic's access without losing the bucket, and she figures a redeploy could undo it later.

With customer-owned storage for Enterprise Frontier Safeguards (EFS, in beta on Claude Platform), she removes access by deleting the bucket's stack. This is the last step, after the delete of the External Storage, Anthropic's record of the bucket, finishes. The stack's name appears in her deploy command:

- `anthropic-storage-<RoleDigest>`, or
- `anthropic-storage-<organization ID>` for a setup with fixed role names.

The bucket and its key survive the stack deletion. Her fallback plan doesn't work, though: deploying the template again doesn't restore Anthropic's access. Before selecting that bucket for a workspace again, she contacts her Anthropic account team.